The Claude Compliance API is the interface that powers Claude's integrations with security and compliance tools, which Anthropic introduced on May 21, 2026. It gives enterprise security and compliance teams programmatic access to two types of data. The first is conversation content from Claude Enterprise, and the second is activity events across both Claude Enterprise and the Claude Platform.